A researcher who wants to run data analyses, query scientific databases, survey the literature, make reproducible figures, or reach remote compute no longer does so in a separate desktop program. These tasks are available in Claude after switching on Claude Science, which is in beta. On a Team or Enterprise plan there can be one earlier step: the organization's admin may have to enable or permit Claude Science (beta) first.